# Questions about permission controls in Claude Code managed settings

Managed settings are the Claude Code settings an organization deploys to every developer's machine. These questions cover several controls that an administrator can put in them.

**How do I turn off `bypassPermissions` mode?**
Set `disableBypassPermissionsMode` to the string `"disable"` inside the `permissions` object:

```json
{
  "permissions": {
    "disableBypassPermissionsMode": "disable"
  }
}
```

**How do I limit the permission rules that developers add themselves?**
Use `allowManagedPermissionRulesOnly`, a top-level key that sits outside `permissions`. With the value `true`, it limits which permission rules apply from user files, project files, local files and `--allowedTools`:

```json
{
  "allowManagedPermissionRulesOnly": true
}
```

**I added the deny rule `Read(./.env)`. Is the file now closed to every program?**
No. When `Read` rules are the only control, programs such as scripts and MCP servers remain able to open a denied file.

**What controls which MCP servers developers can run?**
A managed MCP allowlist, which the administrator sets.

**Is there a larger example for organizations with the HIPAA configuration applied?**
Yes. If your organization has the HIPAA configuration applied, look at `settings-hipaa.json` and `README-hipaa.md` in the settings examples repository, https://github.com/anthropics/claude-code/tree/main/examples/settings. They give a fuller `managed-settings.json` that covers sandboxing, a network allowlist, credential protections and local data retention.